**Choosing where a self-hosted Managed Agents server sends model calls**

Left at its default, a self-hosted Claude Managed Agents server calls the Claude API with `ANTHROPIC_API_KEY`, which is the `anthropic` provider. Amazon Bedrock, reached with your AWS credential, is `bedrock`. Claude Models on Google Cloud (Google managed) uses Google Application Default Credentials and is `vertex`. Microsoft Foundry accepts a Foundry API key or Microsoft Entra ID and is `foundry`. A model gateway that you run, given a key or token that it accepts, is `gateway`. Each of these names is a value of the `inference.provider` setting.